**Async results in `messages` make one tool mandatory**

Once a Claude Messages API request includes an async call's running result (still in progress) or late result (delivered afterward), one tool can't be missing at the end of the conversation. Without it, the response is a 400 error. Take care with this when using `tool_addition` and `tool_removal` blocks from the mid-conversation tool changes beta, since they alter which tools are available. The tool that has to be available after the final message is the wait tool.